A developer is building an on-call assistant that queries server logs, reads the results and queries again. She wants Claude to reason about an outage while it calls her functions, but her loop code currently throws away everything except the calls.

On the Claude API, thinking (Claude reasoning before it responds) works with tool use. A tool loop is the series of requests in which Claude calls tools and the application returns results. With thinking active, that loop involves sending thinking blocks, the response parts that hold the reasoning, back to the API. Her code needs to keep them for that purpose.

Two spending controls behave differently here. `max_tokens` is a hard limit on thinking and text together, and each request of the loop has its own. A task budget tells Claude how many tokens the whole agent loop has, as a target and not a cap.